**Q: We maintain an MCP client and a server that already use form elicitation. Does adding URL mode mean rewriting everything at once?**

No. Model Context Protocol proposal SEP-1036 (created 2025-07-22, status Final) describes a gradual migration to URL mode elicitation, the mode that sends users to a URL in the browser. Existing form elicitation implementations continue to work once the `mode` parameter is added to `elicitation/create` requests. Your client MAY support only form mode at first to maintain compatibility. Your server SHOULD check the client's capabilities before it sends a mode-specific request, so that it knows whether the client declared `form`, `url` or both. These rules describe the design as accepted, and the current MCP specification and its changelog cover anything that changed afterwards.